The Admin API workspace endpoints on Claude Platform accept three kinds of credential. One is a Console Admin API key. Another is an access token carrying the `org:admin` scope. The third is a personal or service account key scoped to the organization, which acts with the permissions of the user or service account behind it. Any key limited to a single workspace, workspace keys included, doesn't work on these endpoints.